**Is `remaining` a required field? My loop only ever appends tool results to one growing message list.**

It's optional, and in your design you should leave it out. A `task_budget` object needs `type` and `total`, and `remaining` defaults to `total` when absent. Because each request carries the whole uncompacted conversation, the server can track Claude's countdown without help from your client:

```python
output_config = {
    "effort": "high",
    "task_budget": {"type": "tokens", "total": 64000},
}
```

The field exists for clients that summarize or rewrite their own history between requests. Decrementing it in an append-only loop under-reports the budget to the model. Task budgets are in beta on the Claude API, so send the `task-budgets-2026-03-13` header (`betas=["task-budgets-2026-03-13"]` in the Python SDK).